**Once our school is set up on Claude for Teachers, who gets access and what's included?**

After a U.S. K-12 school or district is set up, its educators and school staff get free access to Anthropic's Claude for Teachers. The access covers Claude capabilities for K-12 educators: teaching skills, state standards together with the high-quality curricula beneath them, and connections to the K-12 tools that teachers already use. Access is not limited to classroom teachers, since school staff are included as well.